A regulatory affairs lead at a small drug developer has a folder of early documents on an investigational compound and a blank page where the phase 2 protocol should be. Until now she has started each protocol by copying an old one and rewriting it section by section.

Claude's Clinical Trial Protocol Draft Generation demo skill is built for this starting point. It digests the initial documentation about a new medical device or an investigational drug and follows regulatory guidelines to generate an initial draft of a phase 2 or phase 3 trial protocol. The skill ships as `clinical-trial-protocol-skill` for upload in Claude.ai and can also be installed in Claude Code. It is a sample, so she should read its README.md file first and adjust it to her workflow. Its output is an initial draft.